Devraj has just inherited a logistics company's inventory service from a developer who left. He wants an AI assistant to help, but he dreads typing out a long explanation of how the folders are arranged, which libraries the service depends on and what conventions the code follows.

In Claude Code, he does not have to write that briefing himself. The first thing to do when starting with Claude Code on a project is to run one command:

```
/init
```

The `/init` command tells Claude to scan the entire codebase and work out the project's structure, dependencies, coding style and architecture. Claude then summarizes everything it learned in a special file called CLAUDE.md. That file is automatically included as context in later conversations, so Devraj's next request about the inventory service starts from an understanding of the project.